**A self-hosted runner exits with `RegisterRunner failed:` behind a TLS-inspecting proxy**

Behind a TLS-inspecting proxy, a Claude Code self-hosted runner (public beta, Team and Enterprise plans) may quit at startup, printing `RegisterRunner failed:` with an error like `self signed certificate in certificate chain`. The runner doesn't trust the certificate authority that issued the certificate it received. Put the proxy's root CA in a PEM file and point the runner's environment at it. Git clones through the proxy need their own setting, `GIT_SSL_CAINFO`, because Git ignores the runner's variable. The variable for the runner, which its sessions inherit, is `NODE_EXTRA_CA_CERTS`.